**We're still designing our deployment of self-hosted Claude Managed Agents. Are there architecture choices that would cost us risk detection?**

Two choices switch the feature off:

1. **Your own authorization service.** A server that uses one has risk detection off.
2. **Tenant setup.** Risk detection is also off when the server is set up for several tenants, or set up to reject calls that have no workspace.

With either choice, risk detection doesn't appear in the console. The tenant case leaves a trace that you can search for: the startup log contains `risk_detection.serve stays off`. If your team plans to rely on risk detection to review sessions, settle both questions before you build the rest of the deployment.